The `APIKey` object that the Claude API's Enable API Key endpoint (`POST /v1/organizations/api_keys/{api_key_id}/enable`) returns includes several identifying fields. In the example response, `id` begins with `apikey_` and `key_type` is `"user"`. The fields `created_by`, `principal` and `scope` are nested objects, each with its own `type`:

```json
{
  "id": "apikey_01BcDeFgHjKmNpQrStUvWxYz",
  "created_by": {
    "id": "user_01WxYzAbCdEfGhJkMnPqRsTu",
    "type": "user"
  },
  "key_type": "user",
  "principal": {
    "type": "user_actor",
    "user_id": "user_01WxYzAbCdEfGhJkMnPqRsTu"
  },
  "scope": {
    "type": "workspace",
    "workspace_id": "wrkspc_01AbCdEfGhJkLmNpQrStUvWx"
  }
}
```

The remaining fields of the object are omitted from this excerpt.